`slack_data_bot.ipynb` is a Claude Managed Agents cookbook that wraps the data analyst agent from `data_analyst_agent.ipynb` in a Slack bot. That analyst turns a CSV into a narrative HTML report. With the bot in place, a user mentions it with a CSV and gets the report back in the Slack thread. Replies continue the same session, which in Managed Agents persists files, tool state and conversation across turns.